# Claude Code before and after: six behavior changes in 2.1.160 to 2.1.163

Anthropic's coding tool Claude Code changed several existing behaviors over four releases. The table sets the earlier behavior beside the new one.

| Area | Before | After | Version |
|---|---|---|---|
| Editing after a search | Edit required a separate Read after a file was viewed with `grep` | Single-file `grep`, `egrep` and `fgrep` commands satisfy the read-before-edit check | 2.1.160 |
| Dynamic-workflow trigger keyword | `workflow` | `ultracode`, highlighted in violet in the prompt input | 2.1.160 |
| Failed Bash command among parallel tool calls | It canceled the other calls in the same batch | Each tool returns its own result independently | 2.1.161 |
| Grep or Glob listed in `--tools` on native builds with embedded search | The names were silently ignored | The dedicated search tools are provided | 2.1.162 |
| Clicking a slash command in the autocomplete menu | The command ran immediately | The command fills the prompt, and Enter runs it | 2.1.162 |
| Remote Control indicator | A startup message | A persistent footer pill with a link to the session | 2.1.162 |

The keyword rename has one qualification. Typing the word "workflow" no longer triggers a run, but asking for one in your own words still works.

Two related additions sit outside the table. In 2.1.162, `/effort` began confirming when the chosen level will persist as the default for new sessions. In 2.1.163, Stop and SubagentStop hooks gained the ability to return `hookSpecificOutput.additionalContext`, which passes feedback to Claude and continues the turn without the label of a hook error.